"Hands-on with MCP servers" is the second part of the Claude Academy course "Introduction to Model Context Protocol", where MCP stands for Model Context Protocol. Two lessons belong to it, in this order: "Defining tools with MCP" and "The server inspector". The part sits between the course's "Introduction" and the part named "Connecting with MCP clients".